**What happens if I start a streaming request in the Anthropic TypeScript SDK with a signal that's already been aborted?**

Version 0.5.8 of the Anthropic TypeScript SDK, released on 2023-07-22, addressed exactly this case. It changed streaming so that a request throws an error immediately when the signal passed in is already aborted. The signal here is the `signal` request option, which the client began accepting in version 0.5.5 on 2023-07-13. Note the conditions of the 0.5.8 change: it was listed under streaming, and it concerned a signal that was in the aborted state at the moment it was handed to the request. Code that may pass such a signal should be ready to catch that error.